A solutions architect at a consulting firm is filling in the permissions that a client's Zoom app should request. The app will list, read and update clinical notes, and he wonders whether one broad permission can be assumed to cover all three calls.

The healthcare reference in the Zoom plugin, a partner-built Claude plugin in Anthropic's knowledge-work-plugins repository, advises looking it up. It notes that scope names, Zoom's names for such permissions, are defined per operation and frequently use granular scope names. Its instruction reads: "Check the API Hub operation page for the exact scopes before implementation."

The reference's endpoint table for the Zoom Healthcare API lists methods, paths, summaries and operation IDs, with no scope column. Since scopes are set per operation, he opens the Zoom API Hub operation page for each of `GetClinicalNote`, `GetaClinicalNote` and `UpdateClinicalNote`, and records the exact scopes before implementation begins.